**Dropping a named profile or federation credential from Claude Code**

When Claude Code should go back to your claude.ai login instead of a named profile or Workload Identity Federation, the change has to happen in two places: the shell you launch Claude Code from, and every file that also sets the variable, for example `~/.claude/settings.json` or `~/.zshrc`. For a named profile, the variable to clear is `ANTHROPIC_PROFILE`. For federation, clearing just one of `ANTHROPIC_ORGANIZATION_ID` and `ANTHROPIC_FEDERATION_RULE_ID` is enough, since Claude Code uses them only as a pair. A restart and `/login` complete the switch.